Claude for Outlook is handled separately from Excel, Word and PowerPoint in the Claude Office add-in's direct cloud setup: it has its own manifest and extra prerequisites. One prerequisite is a newer model. On a third-party platform, Claude for Outlook supports only Claude Opus 4.7 and later and Claude Sonnet 5 and later. If only older models are enabled, the add-in connects and then fails on every message. The `/claude-for-msft-365-install:setup` wizard has Claude confirm one of the supported models in its Step 6.